# Worked example: two Claude Code settings files, one set of sandbox network lists

A developer on macOS keeps this in the user file, `~/.claude/settings.json`:

```json
{
  "sandbox": {
    "network": {
      "allowedDomains": ["github.com"],
      "deniedDomains": ["uploads.github.com"],
      "allowLocalBinding": true
    }
  }
}
```

The repository's project file, `.claude/settings.json`, adds npm:

```json
{
  "sandbox": {
    "network": {
      "allowedDomains": ["*.npmjs.org"]
    }
  }
}
```

Claude Code merges the array sub-keys of `sandbox.network` across settings scopes, so the project's entry extends the user's list. The result matches this single block:

```json
{
  "sandbox": {
    "network": {
      "allowedDomains": ["github.com", "*.npmjs.org"],
      "deniedDomains": ["uploads.github.com"],
      "allowLocalBinding": true
    }
  }
}
```

Sandboxed commands now have GitHub and npm pre-allowed, are blocked from `uploads.github.com`, and can bind to localhost. The merge has one condition: when Claude Code ignores repository entries, the project can't add domains to the user's list.

The Boolean deserves separate attention. `allowLocalBinding` defaults to `false`. Setting it to `true` lets sandboxed commands on macOS listen on any local address, for instance to start a dev server, and connect to any port on localhost. If that dev server listens on a non-loopback address, other machines can connect to it. If a debugger or another localhost service runs without authentication, it can act for the command outside the sandbox. The key has no effect on Linux and WSL2. It can go in any settings file, with limits on project and local settings.